# Code review: an advisor-only agent leaving the `coordinator` type

A pull request updates a Claude Managed Agents (beta) agent with the Python SDK. The agent used the older `coordinator` multiagent type, and its `agents` list held one entry: an advisor, a model that the agent consults mid-turn. The author proposed this value for `multiagent` in `agents.update()`, where `advisor_model` holds the advisor's model:

```python
multiagent = {
    "type": "multiagent_20261001",
    "advisor": {"type": "enabled", "model": advisor_model},
}
```

**What is right.** The advisor sits in the correct place. On `multiagent_20261001` it is the `advisor` member of the block and no longer a list entry, and the new block travels in one update call.

**What is missing.** Switching the type swaps out the entire block, and each member absent from the request gets its default. Dynamic workflows, which let the agent start background runs of many agents, default to on for this type. The proposed update would therefore enable workflows although nobody asked for them. Omitting `workflows` never turns them off; only `{"type": "disabled"}` does.

This agent had no helpers before. It does its own work and merely takes advice, so both `subagents` and `workflows` should be disabled.

**Requested change:**

```python
multiagent = {
    "type": "multiagent_20261001",
    "advisor": {"type": "enabled", "model": advisor_model},
    "subagents": {"type": "disabled"},
    "workflows": {"type": "disabled"},
}
```

**Testing note.** Verify the result in a newly created session. Sessions that existed before the update retain the `coordinator` block, so they will not show the new configuration.